The GSA agreement that Anthropic announced on October 27, 2026, a deal with the General Services Administration, offers a 40% discount on Claude that extends to state, local, tribal, and territorial governments. Those governments can receive the same reduction on Claude Enterprise, Claude for Government, and the Claude API that the agreement sets for government agencies.